Tomás is writing a desktop assistant that connects to Model Context Protocol (MCP) servers. It already shows the resources returned by `resources/list`, but a colleague's server also publishes address patterns with placeholders, and his app has no way to show them yet.

Those patterns are resource templates, and under MCP specification 2026-07-28 a client discovers them with their own method, `resources/templates/list`. The request accepts an optional `cursor` parameter:

```json
{
  "jsonrpc": "2.0",
  "id": 3,
  "method": "resources/templates/list",
  "params": {
    "cursor": "optional-cursor-value"
  }
}
```

This example leaves out the `_meta` request metadata for brevity. Every real request must include the required `_meta` fields. Template listing supports both pagination and caching, so Tomás's client can page through a long set of templates and cache what comes back.